Brex's integration for Claude, found in the Claude marketplace, has six tools that deal with cards, expenses, limits, policy and reimbursements. The two card tools are `get_card_by_id` and `list_my_cards`. Expenses are covered by `list_my_expenses`, limits by `list_my_limits`, and expense policy by `get_expense_policy`. The sixth, `get_reimbursement_payout_date`, is the reimbursement tool. These six are part of the ten tools named on the listing.